**Testing a browser driver with no API request (Anthropic Python SDK)**

You can exercise a browser toolset driver, together with its policies and its `confirm` hook, with no request to the API. Build the tool call by hand, setting `toolset_name` to `"browser"` and `name` to the member under test, and give it to your driver instance, `browser`:

```py
from anthropic.types.beta import BetaToolUseBlock

block = BetaToolUseBlock(
    type="tool_use", id="toolu_1", toolset_name="browser",
    name="navigate", input={"url": "example.com"},
)
print(browser.tool_result(block))
```

The block type is `BetaToolUseBlock`, and the method that processes it is `tool_result()`.